**If we enroll in the Development Partner Program, does Anthropic get our Claude app chats and our production API traffic too?**

No. The Development Partner Program, Anthropic's optional data-sharing program for improving its services and training models, has a narrow scope. Only your Claude Code input and output tokens from the first-party Claude API are provided to Anthropic, meaning what goes into Claude Code and what comes back out.

When you're using Anthropic's commercial products, the sharing doesn't extend to the Claude apps. It also doesn't cover API calls unrelated to Claude Code. If your team uses Claude Code for development and separately runs a product that calls the Claude API, those product calls fall outside the program.